# What the Admin API can and cannot change in Claude Enterprise

User management for a Claude Enterprise (claude.ai) organization runs through the Admin API; there is no separate product for it. The member and invite endpoints live under `/v1/organizations/` and are the same ones that Claude Console organizations call. The group endpoints and the custom-role endpoints also belong to the Admin API, but only Claude Enterprise organizations have them.

Three boundaries define what automation can do.

**Organization roles.** When you create an invite or update a member's role, the API accepts two values: `user` and `managed`. It cannot make anyone an owner or a membership admin. Those administrative roles are granted in claude.ai organization settings, and a member who holds one can be neither modified nor removed through the API.

**Groups.** A key with the `write:rbac_groups` scope can create groups, rename them, delete them, and add or remove their members. The exception is a group whose `source_type` is `"scim"`, meaning that your identity provider provisioned it. The identity provider owns the name and the membership of such a group, so the API cannot alter either.

**Custom roles.** A custom role is a named set of permissions in your organization. The API lists custom roles and the permissions that they grant, and that is the extent of its access. They are managed in claude.ai organization settings.

| Object | Admin API writes | Where the rest is managed |
| --- | --- | --- |
| Member role | `user` or `managed` only | Administrative roles: claude.ai organization settings |
| Group | Yes, with `write:rbac_groups` | `scim` groups: identity provider |
| Custom role | None | claude.ai organization settings |